Every season a youth soccer club's volunteer secretary sends the same registration form to dozens of families. He would like a reusable version that he can revise each year and turn into individual forms, and he asks whether the signing add-on for Claude covers that.

Reusable forms fall under templates in the SignWell plugin, a Model Context Protocol (MCP) server listed in the Claude marketplace for SignWell's e-signature workflows. It has six template tools:

```
template_create
template_update
template_get
template_list
template_delete
template_create_document
```

Five of the names describe managing the templates themselves: create, update, get, list and delete. The sixth, `template_create_document`, joins a template with creating a document, and by its name it is the one closest to producing each family's form. For the yearly revision, the matching name is `template_update`.